# Tools on the Claude API: the basic model

Project management software, databases and files hold much of the information an agent needs, and Claude has no way to check them alone. Tools close that gap. A tool is a function that the developer defines and exposes, and it gives Claude access to the developer's systems. The work is divided in a fixed way: Claude decides when a call is needed, and the developer's own code carries it out. Claude never executes the function itself.

A tool is declared as a JSON schema with three parts: a name, a description and an input schema. The definitions travel in the request body as a `tools` array.

```json
{
  "name": "lookup_building_code",
  "description": "Look up a specific building code section by its identifier. Returns the full text of that code section.",
  "input_schema": {
    "type": "object",
    "properties": {
      "section": {
        "type": "string",
        "description": "The building code section to look up"
      }
    },
    "required": ["section"]
  }
}
```

Of the three parts, the description needs the most care, since it is the text Claude reads when deciding whether to call the tool. Vague descriptions are the number one reason agents misfire or leave available tools unused. The one above states both what the tool looks up and what it returns.

When Claude wants the tool, the API response carries `stop_reason: "tool_use"` along with a `tool_use` content block naming the tool and its input. That stop reason tells the application to run the function and return the output as a tool result, which is a user message containing a `tool_result` block whose `tool_use_id` matches the id of the call. Claude continues from there, and the exchange repeats until Claude has what it needs.